**Our emails need an accessibility pass. What does the Automations.app email plugin for Claude look at?**

The skill for this is `accessible-email-template`, one of the 13 skills in the Email Template Design – Automations.app plugin in the Claude marketplace. Its listing says that it improves email template accessibility and names these areas:

- logical reading order
- headings
- alt text, the written description attached to an image
- contrast
- dark mode
- usable links and buttons

The first two concern how the message is structured, alt text concerns images, contrast and dark mode concern how it looks, and the last item concerns the elements a reader clicks.